Updating an existing deal registration in Zoom Commerce takes the same scope as creating a new one: `zoom_commerce:write:deal_registration:admin`. The three read operations also share a scope, `zoom_commerce:read:deal_registration:admin`. They retrieve the valid Zoom Campaigns a registration can be associated with, list a partner's valid registrations, and fetch the details of one registration. The Zoom plugin in Anthropic's knowledge-work-plugins repository gives this mapping in `granular-scopes.md`, its reference on granular OAuth scopes.